A bike-rental company sorts incoming support emails with an old service built on the Claude API. The developer wrote a home-made fallback chain: try `claude-instant-1.2`, then `claude-instant-1.1`, then `claude-instant-1.0`. When the service is switched back on after a long pause, all three attempts fail.

The chain cannot succeed, because Anthropic retired all three Claude Instant model IDs on the same day, November 6, 2024. Retired is the final stage of the model lifecycle, in which a model is no longer available for use. The Messages API on the Claude API responds to a request for a retired model with a 404 `not_found_error`.

Every Claude Instant entry should come out of the list. The recommended replacement for `claude-instant-1.0`, `claude-instant-1.1` and `claude-instant-1.2` alike is `claude-haiku-4-5-20251001`, so that one ID covers the whole chain.